# Questions to ask before adopting an MCP extension

The answers come from SEP-3392 (Extension Lifecycle), a Final Process SEP created on 2026-09-25 that sorts Model Context Protocol (MCP) extensions into Experimental, Beta and Stable stages. As a Final SEP it records the design as accepted, and the current MCP specification is authoritative for later changes.

**Who is responsible for this extension?**
Open `MAINTAINERS.md` in the extension's repository. The maintainers listed there are its Extension Maintainers, and no extension may have fewer than one. They are appointed by the Core Maintainers and usually lead the associated Working Group or facilitate the associated Interest Group.

**Does a Stable extension switch on automatically?**
No. At every stage, Stable included, extensions stay disabled by default and require explicit opt-in. Maturity does not bind SDKs any more tightly either, as they keep the autonomy that SEP-2133 gives them.

**How can I tell whether a Beta extension has real users?**
Look for the public list of known implementations. Extension Maintainers of a Beta extension SHOULD maintain one, together with the feedback those implementations have given. Because this is a SHOULD, a list may be missing. Where it exists, it is the evidence used when the extension advances to its next stage.

**Can anyone besides the Extension Maintainers change or withdraw it?**
Yes. The Core Maintainers hold on to the authority that SEP-2133 grants them over every extension, and that authority covers modifying, deprecating, archiving and removing it.

**Is a Core Maintainer decision final?**
Not entirely. Lead Maintainers retain veto authority over each Core Maintainer decision that SEP-3392 describes, in line with the MCP governance roles.